A record of which tool connections were checked, and which actions were left untested, is part of what Anthropic's On-Call Kit generates during setup. One placeholder example has `oncall-setup` reading the last 5 pager incidents while noting that creating pages was not tested. Another has it reading feature-flag states and change history, with writes untested because none are permitted. Entries like these go in the Probe result column of the `STACK.md` template in anthropics/oncall-kit.